**We've been building tiered reading lessons for years, so I figured the `k12-lesson-differentiation` skill stores a separate task list for each group. Are `t1`, `t2` and so on the per-tier tasks?**

They are not per-tier. In the ELA mapping of `differentiation.json`, part of Anthropic's anthropics/k12-teacher-skills repository, the keys `shared.t1` through `tN` hold the core reading and writing tasks that all tiers share, with one task per key. Each task is faceted, meaning that it has one version for the teacher and one for the student:

```
{teacher: "the difficulty and what to watch for, as a plain sentence", student: <the task>}
```

The `teacher` facet is a plain sentence stating the difficulty and what to watch for. The `student` facet is the task itself.